Analysts ask a spreadsheet-cleanup agent to merge duplicate customer rows, then switch to another window until it is done. The agent, built on the Claude API, prints a friendly "Starting now" almost at once, and the developer's dashboard celebrates how soon that line shows up. The analysts still say it is slow.

For a chat or agent whose user wants the finished result, the wait that usually matters is the whole task's time. An early greeting gives these analysts nothing to use; they need the merged sheet. The matching metric is time to last token (TTLT), which runs until the full task is finished and includes every model call and tool run. The developer should time from the analyst's request to the completed sheet and judge each latency change against that figure.